**Q: I set `CLAUDE_CODE_EXPERIMENTAL_AGENT_TEAMS=1`, so every request should get a team now, shouldn't it? Claude Code spawned nothing for my last task.**

The variable enables agent teams, an experimental feature that is off by default, but it doesn't guarantee a team for each request. Claude decides whether to spawn teammates based on the task. If what you asked for wasn't complex enough to warrant a team, teammates may not appear.

Teammates are separate Claude Code instances coordinated by a lead session, and they are most effective where parallel exploration adds real value. Examples include research and review, or debugging with competing hypotheses. When teammates don't show up after you ask for them, check whether the task was substantial enough to call for several instances.